A bad deploy sets off a dozen alerts across two channels, and the incident commander wants one explanation, with nothing changed behind her back. Routine 2 in Anthropic's oncall-kit, found in `templates/routines.md`, is written for that:

```
@Claude watch {{#alerts-channel-1}} and {{#alerts-channel-2}}. When a new
alert lands, run the triage skill from the repo and post the diagnosis in
its thread — correlate across channels first, per the skill. If several
alerts land together or relate to an open incident, triage them as one
batch per the skill: one diagnosis naming every alert it accounts for,
never one post per alert. Propose fixes only — never execute anything.
```

Claude is told to correlate across the watched channels first, then run the triage skill (a markdown instruction file in the repo) and post in the alert's thread. Alerts that arrive together, or relate to an open incident, get a single diagnosis that names each one. Fixes are proposals only, so the commander decides what gets done.